So that a team knows what is missing before the admin conversation rather than after it, the first installation step is an inventory of read-only connections. The capabilities to cover are metrics (Grafana, Datadog or similar), logs, the code host, the pager and the team's alert channels. Lacking one does not block the install: each gap is worked around, with the cost written into the Gaps section of `STACK.md`. This is step one, "Check your stack," of Anthropic's On-Call Kit.